Priya manages operations at a small architecture studio whose staff use Claude on a Team plan. The studio has paid month by month since it signed up, and the partners now want to pay once a year. Priya wonders whether that change is possible and who in the studio can make it.

A Claude Team plan with a monthly subscription can be switched to annual billing. The switch is made by an Owner or a Primary Owner of the Team plan. If Priya holds one of those two roles, she can make the change herself, either with the "Switch to Annual" button in the Billing settings or with the "Switch to Annual plan" button on the /upgrade page. If she holds neither role, she asks a colleague who is an Owner or Primary Owner to do it.